**Local Falcon's Claude plugin only covers Google products, correct?**

No. The Local Falcon plugin for Claude supports seven platforms, and three of them, Apple Maps, ChatGPT and Grok, do not carry Google's name or its Gemini brand. Its marketplace listing splits the seven into two kinds. For local search, it covers Google Maps and Apple Maps. For AI search, it covers Google AI Overviews, Google AI Mode, ChatGPT, Gemini, and Grok. With your Local Falcon account connected, you can therefore look at how a business shows up on two map platforms and five AI search platforms through the same MCP server.